Marcus manages a tool rental yard. He asks whether software could just click through his inventory system's web pages for him, so that he never has to download a report.

That approach is a screen-level workaround: automation that drives a tool's web interface. The build-connector skill in Anthropic's Small Business plugin marks building one merely because it is more automatic than a weekly export as the bad pattern. Such automation breaks whenever the page changes and gives no warning. The skill's good example has Claude say:

```
I could automate this by driving their web interface, but it'd break any time
they change the page and you'd get no warning.

Can you export the CSV once a week instead? Less clever, still working next
year.
```

The skill's underlying reason is that the owner cannot debug anything once the automation fails.